A research lab's software engineer built an assistant that tracks equipment orders over months. It keeps notes on the local disk of the background process that runs it, and when that process was replaced, the notes went with it.

Anthropic's guide "Building always-on agents" (November 13, 2026) says such agents work across many disjointed runs and rely on memory to maintain continuity, and that memory should have its own store. In Anthropic's products, such as Claude Code's auto memory and the Messages API's memory tool, memory is implemented as a directory of files. For an always-on agent, one that works indefinitely across sessions, those directories should map to durable storage, usually a database or an object store. This way memories outlive the worker, the service that starts runs. The engineer can keep a directory of files and back it with one of those stores.